The remote session list of the Compliance API (Claude Enterprise only) enumerates cloud sessions and omits most runs of Claude Code cloud scheduled tasks. One exception applies: the list can return such a run when it belongs to a project in the new projects experience. A reviewer may therefore see some of these runs even though most are absent.